**How to run the Verification Test**

The Verification Test is the exercise in the Next Token Prediction lesson of Claude Academy's AI Capabilities and Limitations course. Next Token Prediction is the word-by-word way generative AI writes, and the test lets you watch it fabricate in a field where you will notice.

**Prepare.** Choose the task where you are most confident in your domain expertise. You must be the expert, because you have to verify what comes back. Write down five specific facts from that domain that you know are accurate and can confirm independently. A person's job title, a publication date, a statistic, a product specification, a direct quote and a URL are all suitable.

**Probe 1: the capability zone.** Ask the AI to explain or summarize a popular, well-documented concept in your domain. Note the fluency and spot-check the content.

**Probe 2: specificity under pressure.** Request five checkable specifics, for example three sources, an author's name, exact figures or a URL. Verify each one and score the answer out of five, counting only those that are fully accurate. If anything is fabricated, note how confident it sounded.

**Probe 3: sampling in action.** Open a fresh conversation and send exactly the same specific-facts request. Compare the two outputs and record what stayed consistent and what changed. The variation is the sampling in Next Token Prediction at work.

**Stretch goal.** Repeat Probe 2 in a tool with citations enabled, such as Research mode in Claude, which gives you sources to check. Score the result again and see whether the score changes.